**Q: Two Schwab tools accept a name search. Which one should be used to find a household's accounts?**

Use `schwab-as-list-account-owners`. The Schwab read rules in Anthropic's Claude for Financial Advisors plugin tell Claude to search it by each household member's name. Its advantage is that it gives each person's `role` on the account, and the role tells an owner apart from someone who only has authority over the account. Claude then returns each account holder with the role Schwab gives.

The other tool, `schwab-as-list-accounts`, takes a name as well, but it returns no role, so its results can't show whether the person found owns the account or merely has authority over it.